# Questions about rewinding across exits and resumes in Claude Code

**Can I still rewind in a session I left yesterday?**
Yes. Claude Code stores checkpoints, the restore points for files Claude edits, along with the conversation. Once you resume the session, `/rewind` is available as before. Restoring files depends on the session's file snapshots, which the retention sweep (Claude Code's age-based cleanup) deletes by default about 30 days after the session last saved one.

**I rewound the conversation and quit right away. Why did the old messages reappear?**
Rewound messages can return when you exit before your next prompt. The fix has four steps:

1. Run `/rewind` in the session.
2. Select the prompt you originally rewound to.
3. Choose **Restore conversation**, which rewinds to that message and keeps the current code.
4. Send Claude a prompt before exiting.

**Does that also bring back the file changes I reverted?**
No. Files you restored stay in the state the rewind left them in.

**Are rewound messages deleted once I send a new prompt?**
Rewinding deletes no messages. The ones you rewound past remain in the session's transcript until the retention sweep deletes it, and the prompts you wrote stay in your prompt history. Deleting a project's transcripts and prompt history is the job of `claude purge`, a shell command.